**Why do I keep getting bland, could-be-anyone answers when I ask an AI about my research? Does Anthropic teach a fix?**

AIs tend to give generic answers unless they have context about your work. Claude Academy's AI Fluency for Scientists (beta) devotes a part of the course to this, titled "Give AI the context and goals it needs." It shows you what an AI needs to know to be helpful and how to make that context persist between sessions. By the end of that part, you have an AI that already knows your research, your methods and your goals, along with five experiments to try with it.